**Our engineers run multi-agent setups in Claude Code every day. Has any finance customer said how Claude Fable 5 copes with that kind of load?**

One has. A customer quoted on Anthropic's Claude for financial services page described exactly that situation, saying: "Claude Fable 5 delivers more capable engineering in fewer turns than prior models—handling the complex multi-agent workflows our employees run daily in Claude Code." Two points come out of the statement. The customer found the engineering output of Claude Fable 5 more capable than that of earlier models, and it found the model needed fewer turns to get there. This is the customer's own account of its employees' daily work in Claude Code.